# The Lower Quadrants of a Strip Profile Slide

The first page of a strip profile, a compact company profile for investment banking pitch books, is divided into four quadrants on a 4:3 slide that measures 10" wide by 7.5" tall. PptxGenJS positions objects in inches, with x measured from the left edge and y from the top. The fsi-strip-profile skill, in the investment-banking plugin of Anthropic's anthropics/financial-services repository, supplies example coordinates for content in the two lower quadrants.

On the left, the financial quadrant is assembled in a set order. The header comes first: a narrow accent bar in the brand color, drawn with `slide.addShape(pptx.shapes.RECTANGLE, …)` at x 0.3 and y 3.7, and beside it the title "Key Financials & Valuation" in bold 14pt Arial. A table created with `slide.addTable()` then goes under the header at `x: 0.45, y: 4.1, w: 4.3, h: 3.0`.

That table's three columns are sized by `colW: [1.8, 1.25, 1.25]`, and the widest column holds the metric names. The sample rows are Revenue, YoY Growth, EBITDA, EBITDA Margin, EPS, Market Cap and EV/EBITDA. Text is Arial at 10pt with `valign: 'middle'`, the borders are set by `border: { pt: 0.5, color: 'CCCCCC' }`, and the header row is bold, with 'FFFFFF' (white) lettering on a '003366' fill.

On the right, the skill's horizontal bar and pie chart examples are both sized to fit the bottom-right quadrant, at `x: 5.0, y: 4.1, w: 4.5, h: 3.0`. Each has 10pt labels and a bold 12pt chart title. The chart box and the table box therefore share the same top edge, y 4.1, and the same 3.0-inch height.